Taking a Zoom integration from design to ongoing operation begins with selecting modules and then picking the auth model for each. Client options are configured next, listeners are registered, and the servers are started. Marketplace subscriptions are wired after that, the app processes API calls and events, and the final stage is operating and upgrading it. These eight steps form the Zoom Rivet lifecycle workflow laid out in the Zoom plugin's rivet-sdk skill in anthropics/knowledge-work-plugins.